**How quote-build re-prices after a counter**

`quote-build`, the quoting skill in Anthropic's Claude for Manufacturing plugin, sets rules for re-pricing when a customer counters. Claude re-derives the affected lines rather than patching the total, working from the operation record stored with the quote. Where the price dropped and the scope did not change, Claude says that margin moved. The skill states that "a price counter never reopens CAD." A new drawing revision is treated differently: it is not a counter, and it goes back to step 7 of the `rfq-to-quote` skill.